**Q: I'm going through the tool list for Ableton's Claude plugin. Apart from the ones that search manuals, what else does it offer?**

Ableton Knowledge, the experimental plugin in the Claude marketplace for questions about Ableton products, provides five tools beyond its manual searches:

- `search_release_notes`
- `search_knowledge_base`
- `search_videos`
- `search_transcripts`
- `get_ableton_knowledge_info`

Four of these are search tools, named for release notes, the knowledge base, videos and transcripts, and the fifth is `get_ableton_knowledge_info`. Counted with the four manual-search tools (`search_live_manual`, `search_push_manual`, `search_move_manual` and `search_note_manual`), the plugin's listing shows nine tools in all.